**New to this codebase and told to move it from Opus 5.5 to Fable 5.2. Do I have to rewrite our API calls and tool handling?**

Not the basic structure. Claude Fable 5.2 uses the same Messages API and tool use patterns as Claude Opus 5.5. Start by changing the ID:

```python
model = "claude-opus-5-5"  # Before
model = "claude-fable-5-2"  # After
```

Both models always think adaptively, meaning the model determines when and how much to think, and both return a 400 error for forced tool choice. Those parts of your requests carry over as they are. Differences exist elsewhere, including data retention, prefix checks, pricing, and default effort, and they apply whether you move main traffic or only a fallback path onto Claude Fable 5.2.